A developer at an energy company maintains a tool that reads a Slack channel's stored Claude settings, changes the instructions, and writes them back. Some channels run on self-hosted machines reserved for a few engineers, and she worries that sending the same machine group back will be refused.

Those machines form a restricted pool in Claude Tag, meaning a self-hosted runner pool that only some members may use. In the Claude Tag API, a beta for Claude Enterprise organizations only, reading a channel or workspace on such a pool returns the pool's `ccpool_` ID in `environment_id`, like any other. Resending that ID to the level that stores it makes no change to the environment, so her round trip can leave the field in place. Putting a different level on the restricted pool returns `400`.

Pools that every member may use have no such limit: the API allows putting a channel or workspace on one.